Halfway through a refactor, Oskar wants to switch thinking off in Claude Code without stepping through a menu. Later he needs to make the same kind of change in a scripted run and from a Remote Control session.

Claude Code 2.1.181 added the `/config key=value` syntax, which sets any setting straight from the prompt. For Oskar's case the command is:

```
/config thinking=false
```

The syntax works in interactive sessions, in print mode (`-p`) and in Remote Control, so all three of his situations are covered. When he can't remember the short name for a setting, a command added in Claude Code 2.1.183 lists all available shorthand keys for `/config key=value`:

```
/config --help
```

The two features came in separate releases: the assignment syntax in 2.1.181 and the key listing in 2.1.183.